**We added several entries to Blocked shell commands in Claude for Government. That stops Claude from running them in the Code tab's terminal too, doesn't it?**

It doesn't. The **Blocked shell commands** list has no blocking effect on commands that Claude types into the Code tab's terminal in Claude Desktop, which is the user's own shell. The control that does reach those commands is **Require approval for each command**, a sub-setting on the **Shell commands** card. It applies to terminal commands in every permission mode, whichever one the user picks. Administrators can use that same sub-setting to require a prompt before Claude uses its shell tool, so it covers both ways Claude issues these commands.